At a public library network, a developer demos a cataloguing agent that combines two Claude models. It costs less than the old setup, which ran the stronger model at one fixed setting, and the developer asks to ship it.

A single comparison point doesn't settle the question. On the Claude Platform, one model covers a range of score and spend as its effort level changes. A multimodel pairing earns its place only if it beats that entire curve.

The fair test uses the library's own cataloguing records and two baselines. One is the same model at lower effort. The other is the next model down, running alone; among the newest measured models the order from lowest cost and capability is Claude Haiku 5.5, Claude Sonnet 5.5, Claude Opus 5.5 and Claude Fable 5.2. If the pairing doesn't beat those baselines, it isn't worth building.